Usage split into time buckets, or cost broken out user by user, is reporting data, and it comes from the Analytics APIs or the Usage and Cost Analytics API. A different need is setting, tracing and adjusting the cap on each Claude Enterprise member while seeing how much that member has spent in the period so far. That second need is met by the Spend Limits API, whose per-member spend figure is the period-to-date amount.